**I thought `_log.yaml` in the `litigation-legal` plugin was off limits for hand edits, since the slash commands write it. Is that so?**

No, direct edits are allowed, with one condition. In the `litigation-legal` plugin from anthropics/claude-for-legal, `matters/_log.yaml` is the ledger with one row per matter, and three commands write to it: `/matter-intake`, `/matter-update` and `/matter-close`. You may also change it by hand, but the change should be reflected in the affected matter's `history.md`, the event log in that matter's folder. If you alter the row for `employment-smith-2026`, for example, add an entry recording the change to `matters/employment-smith-2026/history.md`.